**Numbers pass through, objects need a look**

When reviewing Claude API code for the `anthropic` Python SDK 1.x, a useful test is whether an HTTP setting is a plain value or a library object. `max_retries=3` and `timeout=30.0` are plain values and stay as they are. Something like `httpx.Timeout(60.0, connect=5.0)` going into the SDK, or a response object coming back out, is where the upgrade matters. The reason is that 1.x moved its HTTP layer to an API-compatible, maintained fork of `httpx` with identical classes and behaviour, named `httpx2`.